An outsourced accountant keeps her client's realized profits and losses from token sales on one line of the books, and she worries that a rule-building tool will insist on two. The tres-erp-rule-suggestions skill, from the TRES Finance plugin for Claude Code, leaves the choice to her.

Rules on the Tres Finance platform have separate `gain_account` and `loss_account` fields, and the skill's sample default rule points them at different accounts:

```json
"gain_account": "233",
"loss_account": "234"
```

The skill's lessons learned note, however, that users may prefer a single combined Realized Gain/Loss account, typically of type `other_expense`, rather than separate gain and loss accounts. For that reason it tells Claude to always ask about this during gap analysis, so the accountant can state her preference for one account.